When a published project status page needs updating, the phrase to use is "refresh the artifact". The page is then redeployed at its existing URL rather than a new one, and the user receives a delta summary that covers what changed. This is how updates work in Project Artifact, the Claude plugin that publishes tabbed status pages as claude.ai artifacts.